`The server has refused to renew this session's access to the model` tells you that a Claude Code self-hosted session's `CLAUDE_CODE_OAUTH_TOKEN` has expired and the runner's requests for a new one got HTTP 400. The runner logs `the server has refused to renew the inference_token`. Turns fail, and the runner keeps requesting a token while the session's process runs. On success the session shows `The server renewed this session's access to the model`. Otherwise the process eventually exits with a failure such as `The session process exited with code 1`. Self-hosted environments are in public beta on Team and Enterprise plans.